A platform lead named Ingrid distributes plugin marketplaces to her developers through managed settings. One of them holds plugins that she prefers to update on her own schedule, and she wonders whether anything is about to change that.

Something is. The Claude Code 2.1.331 changelog announced a change for a future release, on or after November 30, 2026: plugin marketplaces in managed `extraKnownMarketplaces` will auto-update by default. Version 2.1.331 gave notice of this; the change itself comes in that later release.

To opt a marketplace out, Ingrid sets this on its entry in `extraKnownMarketplaces`:

```json
"autoUpdate": false
```

The opt-out goes on the individual entry, so she adds it to the marketplace she wants to hold back and leaves her other entries to follow the coming default.